**The `slack_grid_channel` member of `items.sources`**

`slack_grid_channel` is one of the settings-level members in the `anthropic_beta_claude_tag_slack_channels` data source of the Anthropic Terraform provider. It appears under `items.sources.environment_id`, `items.sources.guest_policy` and each entry of `items.sources.instructions`, where `sources` records the level that a channel's setting comes from. In all three places it holds a read-only attribute named `slack`, which the schema describes as "Slack's own identifiers for the channel under that other workspace."

```
items.sources.environment_id.slack_grid_channel.slack
items.sources.guest_policy.slack_grid_channel.slack
items.sources.instructions.slack_grid_channel.slack
```